Hana, a knowledge lawyer training new associates, gets two questions: which part of the tool chooses where a draft is saved, and which part judges whether looking across clients is sensible. For the regulatory-legal plugin in Anthropic's claude-for-legal repository, the matter-workspace skill, which manages one folder per client engagement or "matter", does neither.

It does not auto-route outputs. The substantive skill, meaning the one doing the legal work, decides where to write. The matter-workspace skill tells it which folder is active and has no say in what goes into that folder.

Nor does it decide whether cross-matter reading is appropriate. That is governed by the `Cross-matter context:` flag in the practice-level CLAUDE.md, and in the skill's words, "It reads the flag and obeys." Hana can tell the associates that the skill follows whatever value the flag holds.